**New to the Anthropic Python SDK here. I have a markdown file, `CLAUDE.md`, and I'd like to know its size in Claude tokens. How do I hand a file to the counter?**

Read the file into a string and pass that string as the content of a user message to `client.messages.count_tokens`, the Python method for the Claude API's token counting endpoint:

```python
from anthropic import Anthropic

client = Anthropic()
resp = client.messages.count_tokens(
    model="claude-opus-5-6",
    messages=[{"role": "user", "content": open("CLAUDE.md").read()}],
)
print(resp.input_tokens)
```

A plain string works the same way: put it where `open("CLAUDE.md").read()` appears. The result above is the count for `claude-opus-5-6`. Counts are model-specific, so change `model` if you will run inference with another Claude model.